After each match, a rugby club's analyst asks a C# desktop assistant to tag every tackle in the footage. Tagging runs for minutes. The developer's workaround returns the text "come back later" as a final tool result, and then there is no clean way to deliver the tags.

Async tools on the Claude Messages API replace that trick. The first `tool_result` is marked as running, and a second one for the same call carries the tags. The C# SDK sets this up with object initializers:

```csharp
AnthropicClient client = new() { MaxRetries = 10 };

// entry in the List<ToolUnion> sent as tools
new WaitTool20261101 { MaxWaitSeconds = 600 }

// property on the first ToolResultBlockParam
Status = ToolResultBlockParamStatus.Running
```

Declaring the wait tool is required, because it is how Claude pauses until a result arrives. `MaxRetries = 10` helps the loop outlast a short API overload. The block with `Status` must not set `is_error` as well.